A developer who moves an agent from the Messages API to Claude Managed Agents cannot carry over the setting that fills in Claude's notes between tool calls. The reason is structural: a Managed Agents agent has no `thinking` field, and the setting lives inside that field. In Managed Agents, the app tracks what the agent is doing with session events instead. The setting left behind is the beta display value for progress updates, `thinking.display: "updates"`, which only the Messages API offers.